**Turns that pass 500 model replies in Managed Agents 0.20.0**

Don't count on 500 model replies as a stopping point in self-hosted Claude Managed Agents 0.20.0. Turns that call custom or sandbox tools continue past that number and have no limit on their length, which means an agent can spend more than it did before the upgrade. For any session that runs with no one watching, the control to set is a session budget. Its amount is expressed in cents, so a $5 budget is written `"500"`.